**Just checking before I use it: `k12-check-for-understanding` only builds the check, and lesson planning is handled by other skills in the repo. Right?**

Right. In Anthropic's anthropics/k12-teacher-skills repository, `k12-check-for-understanding` builds a short formative math check and its teacher guide, and three neighboring jobs belong elsewhere. Creating a lesson is the job of `k12-lesson-plan-creation`, which brings its own exit ticket. Tiering a lesson is handled by `k12-lesson-differentiation`. Preparing a teacher to teach a lesson falls to `k12-lesson-prep`. The description of `k12-check-for-understanding` names all three as things it does not do.